Scrolling through his Claude Code commands, Arjun sees what looks like `report` twice. One is his project's skill. The other came from his claude.ai account, where a colleague using a Cyrillic keyboard layout typed one of the letters from that alphabet. On screen the two names look the same.

Claude Code treats a skill name that differs only by a look-alike letter from another alphabet as a different name, so these two entries don't count as sharing a name. The spelling alone won't show Arjun which is which. The `claude.ai sync` label does: `/skills` and `/context` group skills downloaded from a claude.ai account under it. Arjun opens `/skills` and checks which entry carries the label before he runs either one.